Raising the budget of a paused Claude Managed Agents session also resets its budget notification. Suppose a session reaches a budget amount of "1000" (amounts are in cents, so $10) and pauses; at most one webhook goes out for that value. Changing the amount to "2000" arms the webhook again for the new limit. The event involved, part of the webhooks beta, is `session.budget_reached`.